An Owner tells you that the fingerprint you printed from your Claude Enterprise MCP tunnel install is not the one for the certificate authority (CA) that setup added. The switch to the added CA ends there. Leave the old CA and every other entry under **Certificates** unrevoked, since installs that still use a revoked CA fail requests immediately. What comes next is replacing the CA that setup created.